`gateway_signin_required`, `gateway_access_denied` and `org_signin_ended` are values of `startup_failure_reason`, the TypeScript Agent SDK result field (v0.3.274 or later) that explains why Claude Code refused to start. `gateway_signin_required` means the Cloud gateway ended this sign-in. `gateway_access_denied` means the managed settings request to the Cloud gateway came back with a 403. `org_signin_ended`, which requires Agent SDK v0.3.336 or later, means the user's Enterprise Admin Console sign-in has ended, so a retry fails until the user signs in again.